**A departed colleague's scheduled tasks keep running**

Victor left the marketing team on Friday and his Slack account was deactivated. On Monday, the weekly campaign summary he had arranged with Claude still appeared, puzzling his manager, Aisha.

In Claude Tag, which is Claude working in Slack, deactivating a member's Slack account deletes nothing on Anthropic's side. Claude no longer responds to that member, but Victor's account link (between his Slack and Claude accounts), his direct-message conversations and notes, and his messages in channel transcripts all stay.

Routines, the scheduled and run-once tasks, continue as well. Channel routines he created keep running, which explains the summary. Routines he set up in one-to-one direct messages keep running until he's removed from the Claude organization, so Aisha adds that removal to the offboarding steps alongside the Slack deactivation.